**Resumable Messages: platform availability**

Resumable Messages (beta header `resumption-2026-10-08`) has beta status on every platform that offers it:

- Claude API
- Amazon Bedrock, except in AWS GovCloud
- Amazon Bedrock (bedrock-runtime), through InvokeModel only and not Converse, and except in AWS GovCloud
- Claude Platform on AWS
- Claude Models on Google Cloud (Anthropic managed)
- Claude Models on Google Cloud (Google managed)
- Microsoft Foundry